The `status` of each tier in `programs.cyber.tiers`, part of a Claude API user profile, is either `active` or `inactive`. `active` means that the Cyber Verification Program tier applies to the profile. `inactive` comes with no explanation: the tier can be in review, declined, withdrawn, never applied for, or approved but not applied to this profile.

```json
"tiers": {
  "a": { "status": "inactive" },
  "b": { "status": "inactive" },
  "c": { "status": "inactive" }
}
```

The `programs` field is absent under the `user-profiles-2026-09-04` and earlier beta headers.